**`downloads.claude.ai` and `registry.npmjs.org` by Claude Code install method**

`downloads.claude.ai` serves Claude Code's native installer and native auto-updater, among other things. End users don't need those two uses when Claude Code is installed through npm or through a binary distribution that the organization manages itself. `registry.npmjs.org` is the package registry for npm and bun installs of Claude Code, which need it unless the organization mirrors it. Every other use on Claude Code's network allowlist holds whatever the install method, including plugin executable downloads from `downloads.claude.ai`.